A researcher processes a list of repositories with a Python agent, one prompt each, limited to eight turns. On the fourth repository the script receives a final message and then crashes with an exception, leaving the rest untouched.

This is expected behavior in the Claude Agent SDK. With a single-shot `query()`, reaching the turn cap (`max_turns`) or the spend cap (`max_budget_usd`) makes the SDK yield the cap's result message and then raise. The same holds in TypeScript with `maxTurns` and `maxBudgetUsd`. To continue past the error, she wraps the loop in a try block:

```python
try:
    async for message in query(
        prompt="Summarize the open TODOs in this repo",
        options=options,
    ):
        if isinstance(message, ResultMessage) and not message.is_error:
            print(message.result)
except Exception as error:
    print(f"Run ended early: {error}")
```